`prompt_cache.recache_tokens_if_cold` in Claude Code's status line JSON (v2.1.251 or later) is the number of tokens the next request re-caches if the cache has gone cold by then, that is, if the cached prefix has left its TTL. Right after a compaction or a clearing of old tool results, the field is `null`. It stays `null` until the next request records the rewritten conversation's size.